A full picture of a Zoom webinar takes four requests, and the response field often differs from the endpoint name. Panelists and attendees come from `participants` under a field of the same name, but `absentees` returns its list in `registrants`, and `qa` and `polls` each return theirs in `questions`. All four paths follow `https://api.zoom.us/v2/report/webinars/{webinarId}/`. The absentee helper shows the pattern:

```javascript
async function getWebinarAbsentees(webinarId) {
  const response = await axios.get(
    `https://api.zoom.us/v2/report/webinars/${webinarId}/absentees`,
    { headers: { 'Authorization': `Bearer ${accessToken}` }}
  );
  return response.data.registrants;
}
```

The Zoom plugin's "Usage Reporting & Analytics" guide issues the four in parallel through `Promise.all` inside `getWebinarReport`.